The math-olympiad skill, a competition math solver in Anthropic's claude-plugins-official repository, handles numeric-answer problems of the AIME style with a shorter procedure than it uses for proofs. It tells Claude to skip the proof machinery, run 5-7 solvers that take varied approaches, and accept the numeric answer that wins a majority vote. When the solvers produce no majority, Claude verifies the top 2 candidates by substitution.